`^/cma-[a-z]+/git/` is the path pattern for Git requests to a self-hosted Claude Managed Agents server, and the TLS load balancer or ingress in front of the `cma-server` Service gives matching paths a read timeout of 10 minutes. The default read timeout is 2 minutes. The same load balancer must forward paths and headers unchanged, accept request bodies up to 32 MiB (with higher upload limits if you use the Files API), and pass responses through unbuffered. It must never cache a response or resend a `POST` that a server already accepted.